**How usage credits take over at a plan limit**

Usage credits, when enabled on a paid Claude plan (Pro, Max, or Ultra), take over as soon as one included limit is fully used, whether that is a five-hour session limit or one of the weekly limits. Requests switch to pay-as-you-go pricing and keep working. Two conditions end this continuation: reaching the monthly spend limit, or running out of usage credit balance while auto-reload (automatic purchases when the balance falls below a chosen threshold) is off.